A marketing platform generates launch announcements from product briefs through the Claude API. One draft praised a feature that no brief mentioned, and the developer started writing a keyword matcher to flag unsupported sentences.

Claude can be prompted to do this check on its own draft. After generating the response, it looks for a supporting quote for every claim and must retract any claim that lacks one. This reduces hallucinations, meaning incorrect or context-inconsistent text.

```text
Draft a press release for our new cybersecurity product, AcmeSecurity Pro, using only information from these product briefs and market reports.
<documents>
{{DOCUMENTS}}
</documents>

After drafting, review each claim in your press release. For each claim, find a direct quote from the documents that supports it. If you can't find a supporting quote for a claim, remove that claim from the press release and mark where it was removed with empty [] brackets.
```

The empty brackets show reviewers where text was cut.